**Q: How does Anthropic know where my token endpoint is? Also, our MCP server advertises two authorization servers, so will it try both for Managed Agents grants?**

Anthropic finds the endpoint by discovery. For workload authorization grants (beta JWTs that identify an agent in Claude Managed Agents and are exchanged for an access token), Anthropic reads the metadata defined by MCP authorization and locates your token endpoint there.

On the second point, the order of your list decides it. When your protected resource metadata names several authorization servers, Anthropic uses the first one. Put the server that accepts JWT bearer requests and verifies the grants at the top of that list.